Reviewer-A, Reviewer-B and Reviewer-C are identical agents that a collaborative-whiteboard team registered to get several opinions on changes to its sync engine. Every prompt tweak has to be copied three times.

One definition is enough. In a Claude Managed Agents multiagent session (beta), a single agent on the lead's roster, its list of delegates, can be spawned many times. Each spawn is its own thread with isolated context, so the same brief yields independent passes. In the Python SDK, with `reviewer` as a read-only agent that enables only `read`, `glob` and `grep`:

```python
lead = client.beta.agents.create(
    name="Engineering lead",
    model="claude-opus-5-6",
    system="Make the change, then send the same review brief to several Concurrency reviewer threads in parallel. Start a workflow run when the work has many pieces.",
    tools=[{"type": "agent_toolset_20260401",
            "default_config": {"enabled": True, "permission_policy": {"type": "auto"}}}],
    multiagent={"type": "multiagent_20261001",
                "subagents": {"type": "enabled", "predefined_agents": [reviewer.id, {"type": "self"}]},
                "workflows": {"type": "enabled"}},
)
```

Don't carry this over to agents that answer one question at a time, such as support or document Q&A. Extra checkers there multiply the cost of every answer.